**`tool_addition` for an updated schema (beta)**

`tool_addition` handles schema changes as well as new tools. If a tool's schema changes during a Claude conversation, define the tool in a `tool_addition` block of a system message and send the beta header `inline-tools-2026-09-15`. Here `get_weather` gains a `country` field:

```json
{
  "role": "system",
  "content": [
    {
      "type": "tool_addition",
      "tool": {
        "type": "tool_definition",
        "definition": {
          "name": "get_weather",
          "description": "Get the current weather in a city.",
          "input_schema": {
            "type": "object",
            "properties": {
              "city": { "type": "string" },
              "country": { "type": "string" }
            },
            "required": ["city"]
          }
        }
      }
    }
  ]
}
```